Claude Code keys live in the Claude Code workspace, the workspace Anthropic creates automatically for an organization's Claude Code traffic on Claude Platform. Claude Code mints one per user at sign-in, and the Claude Console offers no manual key creation in that workspace. Such a key depends on its owner's membership: it stops working if the owner is removed from the workspace or the organization. In this it differs from a workspace key.